Nobody approved it, yet the tool call went through. In Claude Managed Agents, this is what happens when a tool uses the `auto` permission policy and the server finds the call safe. To recognize the case on a tool-use event, look for these two fields together:

```json
"evaluated_permission": "allow",
"evaluation": {
  "type": "auto",
  "evaluated_permission": { "type": "allow" }
}
```

On `agent.custom_tool_use` events, read the same `"allow"` as permission for your application to run the call, not as proof that it executed.